A ferry-timetable assistant's outbound traffic passes through an in-house sidecar that rebuilds each JSON body from a list of known fields. Its developer replays captured Claude Fable 5.1 chats to measure lost reasoning, and the result is neither pass nor fail.

```text
python3 shared/preserved-thinking-migration/drop_block_probe.py captures/ --yes --json probe.json
```

`drop_block_probe.py` replays conversations with the beta header `thinking-binding-controls-2026-08-01` and always sets `thinking.block_binding.prefix_mismatch_behavior`. A request carrying that field never receives a `thinking_mismatch_allowed` entry in `input_transformations`. When the probe sees one anyway, it concludes that the field was stripped before reaching the API. It marks the turn as not evaluated and the run as inconclusive; exit code 1 signals an inconclusive conversation. Let the field through the sidecar and rerun.

The probe separately prints `WARN` for any `reason` that it doesn't recognize.